# PuTTY keys in Claude Desktop SSH remote sessions on Windows

PuTTY stores private keys in `.ppk` files, a format that the OpenSSH program `ssh` doesn't read. Claude Desktop on Windows can reach the host of an SSH remote session through `ssh` or through its own built-in SSH client, so a `.ppk` identity file has three possible outcomes.

The first outcome is that the host uses the built-in client. This happens when the `sshTransport` setting is unset or `auto` and the identity file chosen in the app is a `.ppk` file that the built-in client can read, such as a version 2 RSA key with no passphrase.

The second outcome is conversion. From version 18.35363.0, Claude Desktop hands `ssh` an OpenSSH-format copy of the `.ppk` file named as the connection's identity file in the app, unless that file keeps the host on the built-in client. The copy lives in the `ssh\ppk-keys` folder under the application-data directory and remains there for as long as a saved connection names the `.ppk` file. The user, SYSTEM, and Administrators are the only accounts that can open it. A key with a passphrase produces a copy encrypted with that same passphrase, and a key without one produces an unencrypted copy.

The third outcome is that Claude Desktop converts nothing. That applies in three situations:

- The key lacks a passphrase, and its file sits on a network share, sits on a different drive from the application-data directory, or is encrypted by Windows.
- The file is named only in `~/.ssh/config`.
- The installed Claude Desktop is older than 18.35363.0.

In these situations the key has to be exported in OpenSSH format, and the user then selects the exported file as the connection's identity file.